`client.Organization.Plugins.Get` and `client.Organization.Plugins.List` read an organization's plugins in the Anthropic Go SDK. `Get` takes a plugin ID string and an `anthropic.OrganizationPluginGetParams` query, calls GET /v1/organizations/plugins/{plugin_id} and returns `*anthropic.Plugin`. `List` takes only an `anthropic.OrganizationPluginListParams` query after the context, calls GET /v1/organizations/plugins and returns `*pagination.PageCursor[anthropic.Plugin]`.

```go
client.Organization.Plugins.Get(ctx context.Context, pluginID string, query anthropic.OrganizationPluginGetParams) (*anthropic.Plugin, error)
client.Organization.Plugins.List(ctx context.Context, query anthropic.OrganizationPluginListParams) (*pagination.PageCursor[anthropic.Plugin], error)
```